Connector text stored in a file is not delivered with its connector call in a Claude Compliance API local session transcript. These transcripts come from sessions on users' machines in Claude Enterprise organizations. On the call side, `input` contains just a reference to the file. On the result side, a saved result offers the file's path and a short preview, with no more of the text.